**Claude Platform on AWS: integration and billing**

Claude Platform on AWS, Anthropic's offering of the full Claude Platform to AWS customers, integrates natively with AWS in two areas: IAM (AWS's identity and access management) and auditing. Billing is handled by AWS, so charges arrive on one AWS invoice. Anthropic states that this spending counts against the customer's AWS commitment.